The build-connector skill in Anthropic's small-business plugin instructs Claude to report, before building anything, what its search for a connection found and what that means in time. The report covers cost, effort and blocker in three lines, which the skill's discovery guide considers enough for the owner to decide. The guide's sample reads:

```
ServiceTrade isn't in the Claude connector directory, but it's on Zapier
with work-order searches that cover what you need.

One thing: at your volume this lands on Zapier's paid tier. Worth knowing
before we build.

Setup is about twenty minutes on your side. Want me to walk you through it?
```